**Checking two desktop updates against a fleet of build servers**

Priyanka looks after the remote machines that her company's engineers connect to from Claude Desktop. Two updates appeared a day apart, and she wanted to know whether the second one changed anything that her servers had to match.

The version details of the two releases were identical. Claude Desktop v6.6395.0 (2026-11-17) and v6.6395.1 (2026-11-18) both bundled Claude Code 2.1.326. For administrators of SSH hosts, both listed SSH helper version 13047a5194346a68538f5525406bf5f861013d73, and both supported the same SSH host launcher contracts: contract 1 for sessions and contract 2 for plugin commands.

The later release, v6.6395.1, had no user-facing changes in General, Code, Cowork or third-party deployments. Priyanka therefore needed to review only the changes in v6.6395.0, and her notes on versions and contracts covered both releases.